Tomás, a staff accountant, needs to see what the company gained or lost on assets it sold, and he wonders which code identifies that file. The `tres-report-create` skill in the TRES Finance plugin for Claude Code lists the LEDGER reports, triggered through the `transaction` GraphQL query, with their `exportFormat` values:

- Transaction Ledger: BASIC_RAW_TRANSACTIONS
- Realized Gains & Losses: EXTENDED_RAW_TRANSACTIONS
- Cost Breakdown Raw Transactions: COST_BREAKDOWN_RAW_TRANSACTIONS
- Rollup Breakdown: ROLLUP_BREAKDOWN
- Ledger Reconciliation: RECONCILIATION
- Cost Basis Roll Forward: COST_BASIS_ROLL_FORWARD
- Asset Roll Forward: ASSET_ROLL_FORWARD
- ERP Pre-Sync: PRE_SYNC_JOURNAL
- ERP Post-Sync: POST_SYNC_JOURNAL
- MT940 Statement: MT940

Tomás wants Realized Gains & Losses, so the value is EXTENDED_RAW_TRANSACTIONS, which doesn't resemble the report's name. Rollup Breakdown needs an extra parameter, `identifier_In`, holding the rollup parent hashes to decompose; without it the report is empty.